Because raw files recorded through the Zoom Meeting SDK on Linux lack headers, playing them back requires stating the format on the command line. For PCM audio, the partner-built Zoom plugin's Linux reference passes `-f s16le -ar 32000 -ac 1`. For YUV video, it sets the size, which should be changed to fit the actual output, plus the pixel format and `-f rawvideo`. The tool is FFmpeg's `ffplay`:

```bash
ffplay -f s16le -ar 32000 -ac 1 audio.pcm
ffplay -video_size 640x360 -pixel_format yuv420p -f rawvideo video.yuv
```